Field engineer Nadia uses Claude on her laptop at the office and on her phone at job sites. A colleague showed her an add-on that runs on the laptop itself, and she wants to know which of her linked services will be usable where.

Connectors, which link Claude to outside apps and services, work across the Claude apps, but each app supports particular kinds:

| App | Supported |
|---|---|
| claude.ai on the web | Remote connectors, including MCP Apps that show interactive content in the conversation |
| Claude desktop app | Remote connectors, plus local connectors installed as desktop extensions |
| Claude mobile app | Remote connectors |
| Cowork | Connectors and plugins |

A remote connector is a remote service that she usually signs in to, so those suit web, desktop and phone alike. Her colleague's add-on is a local connector, which belongs in the Claude desktop app on her laptop.